A Messages API call that used `max_tokens=4096`, `thinking={"type": "disabled"}`, and `output_config={"effort": "high"}` on `claude-sonnet-5` takes this form in Python on Claude Sonnet 5.6:

```python
client.messages.create(
    model="claude-sonnet-5-6",
    max_tokens=20000,
    thinking={"type": "adaptive"},
    output_config={"effort": "low"},
    messages=[{"role": "user", "content": "..."}],
)
```

Thinking is now adaptive (omitting the field also works), effort begins at `low`, and the token limit is higher. That limit is spelled `MaxTokens` in C# and Go and `maxTokens` in Java and PHP. Handling thinking blocks in the response completes the four migration steps for code that previously ran without thinking.